A value beginning with `tnl_` is the **Tunnel ID** of a Claude Enterprise MCP tunnel, and a hostname shaped like `abc123.tunnel.anthropic.com` is its **Domain**. An Owner copies both after making the tunnel in claude.ai, which is done by opening **Organization settings > Tunnels** and clicking **Create tunnel**. The name typed at that point is permanent, as no later rename is possible.